**Timing a move to newer sign-in keys on a mixed fleet**

A construction company has office PCs that update promptly and site laptops that stay on old app versions for months. Ingrid, the endpoint administrator, wants to modernize how staff sign in to the company's LLM gateway without stranding the site laptops.

Claude Desktop on third-party (3P) has deprecated two gateway sign-in keys:

- `inferenceGatewayOidcAuthFlow` gives way to `inferenceIdpAuthFlow` together with `inferenceIdpOidc`.
- `inferenceGatewayOidc` gives way to `inferenceIdpOidc` with `inferenceCredentialKind: "external-idp"`.

The switch should wait until every desktop in the fleet is on a release that reads the new keys. Both `inferenceIdpAuthFlow` and `inferenceIdpOidc` exist since version 2.7032.0. Ingrid therefore leaves the profile alone until the last site laptop has updated. Waiting is safe, because the original keys keep working and no end date has been set for them.